Cache probes report failure through their exit status. After sending one representative Claude API request twice with identical bytes, the script looks at `cache_read_input_tokens` on the second response. A value of zero means that the repeat read nothing from the prompt cache, and the script exits non-zero. This Python fragment shows the check, with the second response's usage held in a dictionary:

```python
import sys

def check(second_usage):
    if second_usage["cache_read_input_tokens"] == 0:
        print("no cache read on the repeated request")
        sys.exit(1)
```

The exit condition concerns the second request only.